At a company that makes bicycle parts, the marketing lead keeps finding the same component translated three different ways in three brochures. The company has already agreed on its preferred terms and its house style, and he would like translations to follow them without anyone pasting reminders into each request.

The DeepL plugin for Claude addresses this problem. Its marketplace listing states that an organization's glossaries, style rules, and custom instructions are applied automatically. The stated result is that "terminology and brand voice stay consistent in every language." The listing's headline makes a similar point, promising translation across 100+ languages "with your preferred styles applied." By the listing's account, then, when the marketing lead translates brochure copy through the DeepL plugin in a Claude chat, his organization's glossaries, style rules, and custom instructions shape the output without being added by hand.